**Where does the returned block go, and do I keep the old messages?**

*I requested a summary with compaction on demand and got a block back. My plan was to append it to the end of my history like a normal reply.*

Appending is the wrong move here. With compaction on demand (beta, Claude API), the returned compaction block goes first in `messages`, and it stands in place of the messages it summarizes. So those old messages come out, and the block leads the list. This swap is your code's job. On-demand compaction has you write a compaction loop that requests the summary and swaps it in, and the timing is also yours: compaction happens when you send the request. Appending the response as usual is how the other kind, compaction at a token threshold, works.